A web developer plans a fractal background for the Claude Code Desktop app's Code tab. Her draft has a function that calls itself, a `while` loop, and a noise helper imported from her own `utils.ts`. None of the three is allowed. A Claude Code mod, a plugin that draws in the interface, animates a backdrop with a shader file that runs on the GPU, and that file must use a subset of TypeScript without `while` loops, recursion, or imports from other files. Her helper code has to live in the shader file itself, while imports from the `claude-code/shader` module that Claude Code provides remain available. To learn the full rules and the functions she can call, she gets the type definitions with the Claude Code CLI and searches them for `claude-code/shader`. The `Shader` element that loads the file requires Claude Code v2.1.326 or later in the Code tab.